When an administrator switches the Compliance API off, or before anyone has switched it on for the key's organization or parent organization, all endpoints reject requests even though the key is valid. The remedy is to enable the API and send the request again. Certain endpoints do keep working for a linked Claude Console organization with Enterprise Frontier Safeguards while its parent has the API off. The rejection is a 400 of type `invalid_request_error` with this message:

```text
Compliance API is not enabled for this organization
```